The `/sprint-planning` skill in Anthropic's product-management plugin (repository anthropics/knowledge-work-plugins) closes its tips with two pieces of advice. "Identify stretch items" means knowing what to cut if things take longer than expected. "Carry over honestly" concerns work unfinished from the last sprint: if something didn't ship, the team should understand why before re-committing to it.